**"Validating what the API validates" in anthropic-sdk-typescript**

"Validating what the API validates" is one of the common mistakes listed in the CLAUDE.md of anthropics/anthropic-sdk-typescript. Contributors are told not to re-validate the tool input the model sent against its schema. A path outside the working directory is a different case: the API never sees it, so a client-side check covers it. The same entry describes `AgentToolContext.maxFileBytes` as a configurable cap.